**Q: Callbacks fire twice after a user leaves and rejoins a session in my Zoom Video SDK Android app. What should teardown include?**

Check whether you remove your event listeners. The Video SDK Android preflight runbook in the partner-built Zoom plugin (`anthropics/knowledge-work-plugins`) advises removing listeners specifically to avoid duplicate callbacks on rejoin.

That advice sits in the runbook's cleanup and upgrade check, which has two other items. You should leave or end the session and release helper and client resources. You should also re-check SDK version compatibility before deployment updates. To test the teardown, the runbook includes a quick probe confirming that leaving and rejoining works with no leaked listener or stream state.